**How to see whether a Claude request wrote to or read from the prompt cache**

Prompt caching lets repeated input, such as a full document sent with many chunks, be written once and read on later requests. Whether that happened is visible in the token counts returned by the Messages API. Tokens written to the cache appear in `response.usage.cache_creation_input_tokens`, and tokens served from it appear in `response.usage.cache_read_input_tokens`. The Python example in the Claude Cookbook contextual retrieval guide of September 13, 2024 displays those two together with the ordinary input and output counts.

```python
response.usage.input_tokens
response.usage.output_tokens
response.usage.cache_creation_input_tokens
response.usage.cache_read_input_tokens
```